To learn whether an Anthropic program such as Enterprise Frontier Safeguards covers an end customer, a platform retrieves that customer's user profile, the Claude Platform record identifying their traffic, and checks the program's key. Example keys are `efs` for Enterprise Frontier Safeguards and `cyber`. All keys are present on all profiles, so the value matters and the presence of a key says nothing. The keys sit in the `programs` field. C# and Go SDK code capitalizes these names as `Programs`, `Efs` and `Cyber`.